**The /update command**

`/update` is a command in the productivity plugin from Anthropic's knowledge-work-plugins repository. The plugin's README assigns it three actions: it triages stale items, it checks memory for gaps, and it syncs from external tools if applicable. Memory here means the plugin's workplace memory, which stores the user's shorthand, people, projects and terminology.

```
/update
```